Releasing a theater's held seats cannot be undone, so a box-office lead signs off each time the agent proposes it. The app currently frees the seats the instant she taps yes.

For Claude Managed Agents (beta), that is too early. When a custom tool call (one the application executes) has permission `"ask"`, a C# client stores the approved call by `call.ID`, sends the confirmation, and waits for the server to echo it. A merely queued echo can still be dropped, so the tool runs only when `ProcessedAt != null` and `Result == "allow"`, matched by `echo.ToolUseID`.

```csharp
Dictionary<string, BetaManagedAgentsAgentCustomToolUseEvent> approved = [];

// when permission == "ask":
bool allowed = Approve(call.Name, call.Input);
if (allowed) approved[call.ID] = call;
await Confirm(call.ID, allowed);

// in the event switch:
case BetaManagedAgentsUserToolConfirmationEvent echo when echo.ProcessedAt != null:
    if (approved.Remove(echo.ToolUseID, out var confirmed) && echo.Result == "allow") await Run(confirmed);
    break;
```

`Approve` decides, `Confirm` sends the confirmation, and `Run` executes the tool. All three are the app's helpers.